`claude bg-pty-host` and `claude bg-spare` are the labels that `ps` and Activity Monitor show for Claude Code's background helper processes. With a corporate launcher configured through `CLAUDE_CODE_PROCESS_WRAPPER` or `processWrapper`, the labels no longer appear, because the launcher's `exec` rebuilds the argument list. Their loss is a side effect, not concealment. The processes are otherwise unchanged, and Claude Code identifies its own processes by binary path, never by display name.